**Q: My `user.tool_confirmation` came back with a 200, so the Claude Managed Agents call is still live and safe to run, right?**

A 200 doesn't prove that. A confirmation for a custom tool call that has already closed, for example through an interrupt, still returns 200. What a closed call never gets is an echo of the confirmation on the event stream. For a client that real users depend on, run an approved custom tool only once the server echoes your `allow` on the stream.

Be careful not to block your whole loop on that echo. It can wait for earlier calls from the same turn, so answer those earlier calls without waiting for it, and run the approved tool when its echo arrives.